"What's new in Claude Opus 5.6" is the page that explains how Claude Opus 5.6 (`claude-opus-5-6`) differs from Claude Opus 5.5 (`claude-opus-5-5`). It complements the Claude Opus 5.6 migration guide, which lists what to change when leaving Claude Opus 4.5, the model Anthropic deprecated on November 23, 2026. Teams heading to Claude Opus 5.5 can work from the same guide, since most of its changes, though not all, also apply to that model.